Months ago, Viktor's predecessor wired up trace export for the Claude add-ins, which their media agency runs through an LLM gateway. Viktor edited the address in the manifest, but spans keep arriving at the old server.

He should look at the agency's bootstrap endpoint, the service that returns configuration to the add-in as JSON. In direct-provider deployments of Claude for M365 (the Claude add-ins for Excel, PowerPoint, Word, and Outlook on Bedrock, Vertex AI, Foundry, or a gateway), the custom OpenTelemetry collector keys can be set by hand in the manifest's taskpane URL or in the bootstrap endpoint response. A value in the bootstrap response overrides the manifest parameter, so an old `otlp_endpoint` there wins.

Hand editing is optional. The `claude-for-msft-365-install` setup plugin writes `otlp_endpoint`, `otlp_headers`, and `otlp_resource_attributes` for the administrator.